`deploymentOrganizationUuid` affects whether users' earlier chats stay listed when Claude Desktop runs on a temporary profile with `bootstrapEnabled` set to `false`, during an outage of the bootstrap server, the HTTPS endpoint that returns per-user configuration. Add the value that your server sends to the profile, or remove the key if your server sends none. If `bootstrapUrl` points at the Enterprise Admin Console, use the UUID in that URL.